`CMA_` is the prefix of every environment variable that corresponds to a setting of a self-hosted Claude Managed Agents server. The rest of the name is the setting's key in capitals, with each dot turned into two underscores, so `server.addr` becomes `CMA_SERVER__ADDR`. In the YAML settings file, the same dot marks one level of nesting, which places `addr` under `server`:

```yaml
server:
  addr: 0.0.0.0:8400
```